An accountant with several small clients wants to know where each number will sit before she opens a client's quarterly tax worksheet. If the client used the tax-season-organizer skill in Anthropic's Small Business plugin, the layout is predictable, because the skill's quarterly estimated tax summary has eight sections in a fixed order:

1. Header
2. YTD (year-to-date) snapshot
3. Self-employment tax
4. Federal income tax estimate
5. Total estimated annual liability
6. Quarterly payment
7. Safe harbor note
8. Assumptions

The order follows the calculation. Profit comes first, then the two taxes, then their sum, then the payment due. To see what the estimate took for granted, such as the bracket rate or the business structure, she goes to the eighth section, where the skill bullets every assumption.